# What the Claude Approvals check controls on GitHub

Claude Approvals evaluates GitHub pull requests and adds a check named **Claude Approvals** to each one that it evaluates. The check reports who has to approve the change, following a policy, which is a file in the repository. Reporting is different from blocking: the check stops a merge only where an administrator makes it a required check in GitHub, and the repository's branch rules decide what merges.

Two setups therefore let a pull request merge with no human review: the check is optional in GitHub, or the policy is in observe mode rather than enforced. Requiring the check and enforcing the policy closes those two gaps, but some policy settings, such as `seats: 0`, still let changes through without a person. Anyone who administers a repository or reviews its security should examine how the policy and the GitHub settings combine before enforcing.

Three interactions with GitHub matter early:

- **Neutral results pass.** GitHub treats a neutral check as passing. Files that no policy rule covers produce a neutral result. An open pull request can also still carry the neutral check that it received in observe mode, so rerun the check on it before it merges or enters a merge queue.
- **Direct pushes are unchecked.** A push straight to the default branch gets no check at all. Require pull requests on that branch in GitHub.
- **Claude's review can count.** When Approvals posts Claude's approving review, GitHub can count it as one approval, which is enough to meet a branch rule that requires one. GitHub doesn't count an author who fills a seat in the policy, and it doesn't count an `@claude approve` comment.